**Q: Before I spend time on this: half my team uses Claude and the other half uses a different AI assistant or their editor's built-in one. If I build an MCP server for Claude, am I locked in, and do I need a second server for everyone else?**

You are not locked in. MCP, the Model Context Protocol, is an open-source standard, so an MCP server isn't restricted to Claude. Any AI assistant or code editor that supports MCP can use the same server that connects Claude to your API. The condition to check is MCP support in each tool your teammates use. Where the assistant or editor supports MCP, your one server works for it too.